**Claude's adaptability to new or changed moderation policies**

Claude adapts easily to changes or additions to a content moderation policy, with no extensive relabeling of training data. That makes it a good fit when policies are likely to evolve as product or customer needs shift. A traditional machine learning approach behaves differently, since changing one after it has been established is a laborious and data-intensive undertaking.